**Path of the Cowork files folder**

The Cowork files folder stores artifacts, scheduled tasks, and project files for Cowork (local mode) in Claude Desktop. Its default path is `~/Claude`, where `~` means `%USERPROFILE%` on Windows. The default isn't guaranteed: members can change the folder, and some computers use `~/Documents/Claude`. To read the actual path on a given computer, go to **Settings > Cowork** in Claude Desktop and look under **Cowork files**.